The `stakeholder-summary` skill, part of the commercial-legal plugin in Anthropic's claude-for-legal GitHub repository, turns a finished contract review into a short summary for a business reader. Its format instructions begin with a header. Claude is told to prepend the work-product header defined under `## Outputs` in the plugin's configuration file, `~/.claude/plugins/config/claude-for-legal/commercial-legal/CLAUDE.md`. That header is not the same for everyone: it differs by user role, and the skill points to `## Who's using this` for the role information.